**Piping a grant credential into `ant` can lose its scope**

Sending the credential through standard input is risky: certain `ant` releases discard `scope` there and show no error. Passing only the self-hosted beta is a second mistake, because the flag substitutes for the default beta instead of adding to it. A flag-based call naming both betas avoids the two problems when you add a `wag` credential, used for workload authorization grants (beta) in self-hosted Claude Managed Agents. The command is `ant beta:vaults:credentials create`:

```bash
ant beta:vaults:credentials create --vault-id <id> --display-name Tickets \
  --beta managed-agents-2026-04-01,self-hosted-2026-12-01 \
  --auth '{type: wag, mcp_server_url: "https://mcp.example.com/tickets", scope: "tickets:read"}'
```